**Added a new public key to `published_key_files`, restarted, and nothing changed. Tokens use the old key and our web host shows the old key set. Bug?**

No, both results are expected on self-hosted Claude Managed Agents. `agent_identity.published_key_files` (environment variable `CMA_AGENT_IDENTITY__PUBLISHED_KEY_FILES`) holds paths of extra PEM public keys to include in the key set, and you use it while rotating the signing key. A listed key is only published. The server keeps signing agent tokens with the key from `key_file`, `key_secret`, or `kms_key`. Restarting also doesn't update your web host. The new keys appear there only after you give the list to `export-issuer` and publish the files that it produces again.